**The `eligibility_list_id` path parameter**

`eligibility_list_id` is the path parameter of the Claude API's Download Eligibility List endpoint, `GET /v1/user_profiles/eligibility_lists/{eligibility_list_id}/content`. Its type is string, and its value has the form `elst_...`. The ID identifies one version of an eligibility list, namely the version whose file the request downloads. The endpoint is in beta and is available only to platforms that Anthropic has approved for this.